An administrator who wants to review the actual files inside a plugin version, and not only its metadata, can fetch them as a `.zip` archive. The Claude Enterprise Plugins API hands back the archive it stored for that version, and the response is labeled `application/zip` in its `Content-Type` header. An Enterprise Admin API key with `read:plugins` is sufficient. The path is the version's own path with `/content` appended: `GET /v1/organizations/plugins/{plugin_id}/versions/{version}/content`.